One installation by an admin is what it takes for everyone to get the no-cows board in Claude. That is the setup described in the claude.com marketplace listing for No Cows, the plugin that reaches the board through the no-cows MCP connector: the admin installs it once, and from then on everyone has the plugin.